**How to add and install the financial services plugins in Cowork**

Setup has two stages. First you register Anthropic's public GitHub repository as a marketplace, which is a source of plugins that Cowork lets you browse. Then you install plugins from it.

*Stage one: register the repository*

1. Launch the Claude Desktop app and pick the Cowork tab in the mode selector.
2. In the left sidebar, choose "Customize", and then choose "Browse plugins".
3. Select "Personal", click the "+" button, and choose "Add marketplace from GitHub".
4. Enter this repository URL:

```
https://github.com/anthropics/financial-services
```

The financial services plugins now appear in your marketplace. You will find one core plugin, financial analysis, and three add-ons that build on it: investment banking, equity research, and private equity.

*Stage two: install in the right order*

1. Browse the available plugins in the marketplace.
2. Install financial analysis before anything else. It supplies the shared tools and data connectors that the others use.
3. Install whichever add-ons match your workflow needs.

*After installation*

Installed plugins activate automatically, so there is no separate step to turn them on. Their Skills, which are packaged workflows such as building a valuation model, are applied when they are relevant to your request. To start one yourself during a Cowork session, type `/` or click the "+" button.

Have a qualified professional review any AI-generated financial analysis before anyone uses it to make a decision.